Safe handling of tool output should be planned before an application with async tools is built, most of all when a tool takes a risky step such as a deploy or a payment. With async tools on the Messages API (Claude Opus 4.8 and newer models), Claude keeps working after a call is answered with `status: "running"`. It can therefore call the risky tool before an approval or a check has passed. The application's own code has to enforce that the approval or check comes first.